An internal IT helpdesk agent has grown to dozens of tools spread over several remote servers. A typical ticket, such as a password reset, needs only one or two. The developer has started writing keyword rules to decide which servers to attach.

The agent uses the MCP connector (beta) in the Messages API to reach Model Context Protocol (MCP) servers. For tool sets of this size, it is worth considering `defer_loading` together with the Tool search tool. The pair surfaces only the tools relevant to each query.

The setting can be applied one server at a time, in `default_config` of that server's `mcp_toolset` entry within `tools`:

```json
{
  "type": "mcp_toolset",
  "mcp_server_name": "mcp-server-2",
  "default_config": {"defer_loading": true}
}
```

Another server in the same request can keep a plain toolset entry with no `default_config`, so deferral covers only the servers chosen for it.